An instructor preparing a workshop expects her students to ask why cells are flagged as outliers instead of cut at one fixed number, and how to read the plots. She wants to know where such explanations are collected.

Anthropic's single-cell-rna-qc skill, in the bio-research plugin, keeps them in `references/scverse_qc_guidelines.md`. The skill says this file explains each single-cell RNA-seq quality control (QC) metric and why it matters. It gives the rationale for MAD-based thresholds, the skill's method of outlier detection, and why they are better than fixed cutoffs. It offers guidelines for interpreting QC histograms, violin plots and scatter plots, and it covers species-specific considerations for gene annotations. The file also describes when and how to adjust filtering parameters, along with advanced considerations such as ambient RNA correction and doublet detection.